An operations manager keeps a log of invitations to his firm's Anthropic organization and wants each row to show whether a colleague or an automated job sent it. His team has been typing the sender's name into a notes column by hand.

The Claude API already records this. The `BetaOrganizationInvite` object from the beta Create Invite endpoint, `POST /v1/organizations/invites`, has a `created_by` field naming the sender: a User, a service account, an API key or Anthropic. A person appears as `{"type": "user_actor", "user_id": "user_01WxYzAbCdEfGhJkMnPqRsTu"}`. An API key appears with `type` set to `"api_actor"` and an `api_key_id`. Separate actor objects exist for service accounts, Admin API keys and Anthropic. When the sender isn't recorded, `created_by` is null, so the log needs a fallback for that case.